**Q: We just installed Claude for Manufacturing. How do we give it our labor and burden rates, and where do those numbers end up?**

You enter them in step 10 of the plugin's `onboarding` skill, which asks for each commercial rate in plain language. Before the first question, the skill tells you where the values are going: the plant's private rates page in your Claude account, titled `Plant rates: <company>`. They never go on the setup page, which a teammate may be shown. The plugin's `secret-config.md` puts this notice ahead of the questions so the person answering knows the destination before typing any figure. A plant that prefers a stricter route can set the rates as environment variables such as `MFG_LABOR_RATE` instead.